**Questions and answers on configuring browser toolset members**

*What is `BrowserToolsetConfigs`?*
In the Claude Messages API, it is the object that carries per-member configuration for `browser_toolset_20260801`. A member is one of the toolset's individual tools, and the object has a single optional field for each of them.

*How is the key for a member chosen?*
The key is the member name, the same string found in the `name` field of that member's `tool_use` blocks. A block with `name: "left_mouse_up"` belongs to the action that releases the left mouse button at a viewport coordinate, and its configuration sits under `left_mouse_up`. A block with `name: "mouse_move"` belongs to the action that moves the pointer to a viewport coordinate without clicking, and its key is `mouse_move`.

*Are there dedicated types for a member's overrides?*
Yes. The API defines config override objects for individual actions. The overrides for `triple_click` are described by `BrowserTripleClickConfig`, those for `type` by `BrowserTypeConfig`, and those for `wait` by `BrowserWaitConfig`.

*How do these config types relate to the input types?*
A config type holds a member's config overrides, while an input type describes the `input` of one call. `BrowserTypeInput`, for instance, holds the `text` to type, and `BrowserWaitInput` holds the `duration` of the pause.

*Where does a call say which tab to use?*
It says so in its input. Both `BrowserTypeInput` and `BrowserWaitInput` have an optional `tab_id`, and the active tab is used when it is omitted. The inputs for `scroll` and `javascript_exec` include an optional `tab_id` too.